The zero-argument Anthropic SDK client is the recommended pattern for production workloads that use Workload Identity Federation with the Claude API. Constructed without arguments, it resolves credentials from environment variables or the active profile. In Python:

```python
from anthropic import Anthropic

client = Anthropic()
```

Ship the same container image everywhere, and inject these variables for each environment: `ANTHROPIC_FEDERATION_RULE_ID`, `ANTHROPIC_ORGANIZATION_ID`, `ANTHROPIC_SERVICE_ACCOUNT_ID`, `ANTHROPIC_WORKSPACE_ID` and `ANTHROPIC_IDENTITY_TOKEN_FILE`.